Fixing the model's thinking allowance by hand is no longer an option once code moves from Claude Haiku 4.5 to Claude Haiku 5.5. The newer model uses adaptive thinking and works out for itself whether to think and how much. Any request still carrying a manual budget fails with an error, so the migration step is to find each use of `budget_tokens`, the setting for manual extended thinking, and swap it for adaptive thinking.